An auction house approves paying for Claude in a lot-description tool, and the browser returns with a short-lived code. The developer has to turn it into something lasting.

That step is the code exchange in Linked billing (beta, Claude Platform OAuth). No SDK covers it, so POST JSON over HTTP, here in Python:

```python
response = httpx2.post(
    "https://auth.claude.com/v1/oauth/token",
    json={
        "grant_type": "authorization_code",
        "code": params["code"],
        "code_verifier": code_verifier,
        "redirect_uri": "https://app.example.com/claude/billing/callback",
        "client_id": "clid_01ABcDeFgHiJkLmNoPqRsTuV",
        "client_assertion_type": "urn:ietf:params:oauth:client-assertion-type:jwt-bearer",
        "client_assertion": assertion_file.read_text().strip(),
    },
    timeout=10,
)
```

`params` is the callback's parameters, `code_verifier` is the PKCE secret stored when the approval started, and `assertion_file` is the file holding the app's client assertion. The `redirect_uri` must be the one from the pushed authorization request that opened the approval. Check the callback's `state` and `iss`, then exchange at once: the code expires after 5 minutes.